**Q: What do I actually get back from a root-cause-capa run in Claude for Manufacturing?**

Three of the core outputs are these. First come ranked candidate root causes, each written as a causal chain with For and Against evidence per link and separate Confirm and Kill tests, followed by one cheapest discriminating test for the whole list. Second is the drafted 8D corrective action report, in the plant's or customer's controlled template captured by the `onboarding` skill and never house-styled. Third is an evidence appendix.

The appendix holds the aligned timeline with its verified clock skew and residual uncertainty, the computed SPC (statistical process control) view, the lot analysis, the checks that came back clean, the checks that could not run, and every source file cited.